While reviewing a session log, Kenji, a QA tester at a game studio, sees a permission outcome on an agent event and asks a simple question: which rule produced this result?

In the beta Claude Managed Agents API, `BetaManagedAgentsAgentToolEvaluation` answers that. It names the resolved `permission_policy` that produced the event's `evaluated_permission`, and it comes in three named variants:

```
BetaManagedAgentsAgentToolEvaluationAlwaysAllow
BetaManagedAgentsAgentToolEvaluationAlwaysAsk
BetaManagedAgentsAgentToolEvaluationAuto
```

If Kenji sees the AlwaysAllow or AlwaysAsk variant, that policy is what produced the outcome. Under auto, the evaluation also carries the judgement, so he can read the decision there. The type is an open union, and clients must tolerate unknown variants. When Kenji writes a test script that sorts events by policy, he includes an "other" bucket for any variant beyond these three.